**Showing images in an in-chat widget**

Images meant for an interactive component in the chat should be turned into `data:` URLs by the server and inlined, because pointing the component at a remote image does not work reliably. The same component is also cut off from the page that hosts it, with the host's DOM, cookies and storage all out of reach. These constraints apply to MCP app widgets, the iframe-rendered UI that an MCP server can serve, and they are stated in the `build-mcp-app` skill from the `mcp-server-dev` plugin in anthropics/claude-plugins-official.